**Claude Platform on AWS: worker credentials for self-hosted sandboxes**

Claude Platform on AWS accepts either of two credentials from a Claude Managed Agents (beta) self-hosted worker: AWS IAM (SigV4), or an API key that you generate in the AWS Console. An environment key from the Claude Console is not usable. Attach the `AnthropicSelfHostedEnvironmentAccess` managed policy to whichever IAM principal the worker runs as. That principal additionally requires `sts:GetWebIdentityToken` and `sts:TagGetWebIdentityToken`, granted through a policy of your own.